**Q: My understanding is that Binder Gauntlet's final picks aren't just the top scorers, and that its checks run throughout the selection. Have I got that right?**

Yes. Binder Gauntlet's design brief asks Claude to use the `binder-gauntlet` skill "at every selection round, not just at the end." Its cheap checks run on the current shortlist and are meant to change what is kept, dropped or redesigned, with a running list of what was set aside and why.

For the final panel, the brief asks Claude to cluster the survivors by backbone shape and pick about thirty that cover as many clusters as the scores allow. It also asks for a check that no sequence is a close copy of the target or of anything in the supplied structures or controls.